**Q: What should I use as the primary key for an agent in my permissions table? The grant has a friendly name like "Ticket triage".**

That name is the `nickname` claim, and it must not be used for authorization. In workload authorization grants for Claude Managed Agents (beta, by request), identify an agent by `iss` (the customer's issuer URL) and `sub` together.

A permissions model matters because an issuer check alone lets every agent in the customer's organization get access. Give customers a way to decide what their agents may do: one policy for all agents, or narrower access by `workspace` or `agent_id`. Your authorization server then applies that policy to each calling agent.